With the draft finished, Sofia had one question left. She led an existing Model Context Protocol (MCP) Working Group and had written its founding document in a shared online editor, but she did not know whether it could stay there or where it was supposed to go.

SEP-2149 (MCP Group Governance and Charter Template, created 2025-01-15, now Final) specified the location. Existing Working Groups and Interest Groups had to create their charters, the documents covering mission, scope, leadership and work, at this path, with `<name>` standing for the group:

```
docs/community/<name>/charter.mdx
```

The charter had to conform to the template in Part 2 of the SEP and be created within 8 weeks of the SEP's acceptance. Sofia's step was to put her text in that file within the window, with Core Maintainers reviewing and approving it. Groups without a charter after 8 weeks would be considered inactive and subject to retirement.